Lucia's checkout script invents directory names from timestamps, and she can no longer tell which folder belongs to which task. She would prefer to reuse whatever label Claude Code already has for the isolated copy.

That label is handed to her. A WorktreeCreate hook, which runs when Claude Code creates a worktree, receives a `name` field alongside the common input fields such as `session_id` and `cwd`. The value is a slug that identifies the new worktree. It is either chosen by the user, like `feature-auth`, or generated automatically, like `bold-oak-a3f2`.

```json
{
  "hook_event_name": "WorktreeCreate",
  "name": "feature-auth"
}
```

For a command hook the JSON arrives on stdin, so Lucia can read the slug with `NAME=$(jq -r .name)` and build the directory as `$HOME/.claude/worktrees/$NAME`. Her script should cope with both kinds of name.